Datadog Agent Observability supports the operation of AI agents in production by tracing every workflow step. It also monitors four things: output quality, latency, token usage and errors. According to Datadog's listing on the Claude Marketplace, the tracing and monitoring serve three ends, which are catching regressions, detecting drift and controlling costs.